**Q: How do I get Bedrock's prompt attacks filter working through the Claude apps gateway?**

That filter needs input tags, and the gateway adds them when you set `input_tagging` inside the `guardrail` block in `gateway.yaml` and restart. The gateway server needs Claude Code v2.1.316 or later. This example tags text in every `user` message:

```yaml
upstreams:
  - provider: bedrock
    region: us-east-1
    auth: {}
    guardrail:
      id: gr-abc123
      version: "1"
      input_tagging: user_messages
```

Every `bedrock` upstream must have the same value, or the gateway refuses to start. Tagging has a side effect: according to Amazon Bedrock's documentation, every filter in the guardrail stops evaluating untagged content once a request carries input tags. Try `input_tagging` on a test gateway before you set it on one that developers use.